**Q: Which fields must the Claude Cookbook fraud review agent send when it saves its verdict, and what comes back?**

The agent, running on Claude Managed Agents with MongoDB Atlas, saves a verdict through the custom tool `record_decision`. Three inputs are required: `transaction_id`, `decision` and `reasoning`. `decision` is an enum that accepts only `approve` or `reject`. Four inputs are optional: `confidence` (a number), `risk_factors` (an array of strings), `escalated` (a boolean) and `recommended_decision` (also `approve` or `reject`). After the host-side Python handler writes the decision, it returns a confirmation with the new decision's ID:

```python
{"recorded": True, "decision_id": decision_doc["decision_id"]}
```